Why would a Claude API conversation lose valid thinking when the caller edited nothing? One cause is middleware that lifts instructions out of the message list. On Claude models with preserved thinking, the top-level system prompt should stay the same on every request, and a change to it can invalidate thinking, fail the prefix check and bring a 400 error. Shifting an instruction like the one below into `system` invalidates the existing thinking, so middleware has to leave `role: "system"` messages in place.

```json
{
  "role": "system",
  "content": "Plan mode is off. You can edit files."
}
```